Running infrastructure for a logistics firm, Amara upgrades her tool servers only once in a long while. One server asks the client's language model to write short text, and she wants to know how long a protocol version she adopts late in the transition will keep that ability. The ability is Sampling (`sampling/createMessage`) in the Model Context Protocol (MCP).

SEP-2577, the MCP proposal created on 2026-04-14, counted support per version. Each specification version that includes Roots, Sampling and Logging supports them for one year after that version's own release, not one year after the original deprecation. A version released ten months into the window would thus carry the features until roughly twenty-two months after the deprecating release. This rule depends on the one-year-per-version support policy proposed in a separate SEP, so Amara should verify it against the current specification.